What happens to tool definitions after Claude searches through them? Nothing is stored after the response. Anthropic performs the search on its side, in memory and per call, using the definitions sent in that request. This handling describes Claude Platform's tool search tool (Claude 4.5 and later models), which is eligible for zero data retention, abbreviated ZDR. Eligibility comes with a caveat: restrictions apply to Covered Models.